A hobbyist game developer edited Claude Code's plugin records by hand and left a stray bracket behind. Since then, each time he runs `claude plugin list`, a note appears: `installed_plugins.json could not be read and was rebuilt`, followed by the path of an unfamiliar file.

`installed_plugins.json` is the file in which Claude Code records installed plugins. If it isn't valid JSON, or isn't a list of plugins, it can't tell Claude Code what was installed, which is the situation this note describes. The path in the note leads to a kept file named `installed_plugins.unreadable.<date>.<hash>.kept`.

The repetition doesn't indicate a new failure each time. `claude plugin list` keeps printing the note for as long as the `.kept` file sits beside `installed_plugins.json`. He can open that file to see what the old one recorded and reinstall whatever is missing.